**Reads and writes dip while reach climbs**

A restaurant franchise charts how staff use connected apps from Cowork, including sessions that run in the cloud in Anthropic-managed environments. In mid-December 2026, read and write calls drop while user counts jump.

The counting changes on December 14, 2026. For earlier dates, the Claude Enterprise Analytics API leaves most cloud-session connector use out of these numbers:

- `distinct_connectors_used_count` in user activity, in `cowork_metrics` and `chat_cowork_unified_metrics.sessions`. A user can show connector calls and zero distinct connectors on one day.
- `distinct_user_count` and `unclassified_call_count` for each connector in connector usage.

Those dates are not restated. The numbers can rise on December 14 with unchanged use, and `read_call_count` and `write_call_count` can fall because some calls move to `unclassified_call_count`. The chart should break at that date, without comparing totals across it.